**Switching endpoints does not add validation capacity**

Six repository checks and six archive checks within one minute add up to twelve, which exceeds what a Claude Enterprise organization is allowed. The Plugins API caps marketplace validation at 10 a minute per organization, and `validate_repository` and `validate_archive` draw on that one allowance together. Every validation also counts as a read. The calling key must hold `read:plugins` or `write:plugins`, since one that has only `read:org_audit` or `read:compliance_org_data` cannot make these calls.